Zoom's classic `phone:master` OAuth scope includes a wide set of administrative APIs for sub accounts' Zoom Phone information. They cover phone sites and site settings, phone roles (including Duplicate a phone role), monitoring groups, common areas and Zoom Rooms under a Zoom Phone license. Directories and private directories, external contacts, setting templates and alert settings are also included. The Zoom plugin in Anthropic's knowledge-work-plugins repository lists these APIs in `classic-scopes.md`.